**Q: Am I right that the proxy config for an Anthropic MCP tunnel has to state the tunnel's domain, even though the tunnel was already created with it in the Console?**

That's correct: `tunnel_domain` is required. Anthropic's mcp-proxy strips that domain from each incoming hostname, and what remains is the subdomain it looks up in `routes`. The `/create-docker-mcp-tunnel` command writes the file as `config/mcp-proxy.yaml`:

```yaml
listen_addr: ":8080"
log_level: info
tunnel_domain: <TUNNEL_DOMAIN>
tls:
  cert_file: /data/tls.crt
  key_file: /data/tls.key
routes:
  echo: http://hello-mcp:9000
```

Replace `<TUNNEL_DOMAIN>` with the real domain from the tunnel's Connection section in the Claude Console. The remaining keys make the proxy listen on port 8080, log at `info` level, and use the server certificate and key under `/data`.